# Worked Example: Sorting Out Scheduled Tasks After Dispatch

Maya, who is on a Pro plan, created three scheduled tasks in Dispatch, the now retired Claude Cowork beta: a weekly news digest, a daily tidy-up of a folder on her laptop, and a one-time reminder.

**She saves her data.** In Claude Desktop she clicks "Copy to project." Among the results is a file describing her scheduled tasks: what each does, when it runs, and which folders it uses. The digest and the tidy-up are listed. The reminder isn't, because one-time tasks are left out. The file is only a record, so it runs nothing.

**She checks before rebuilding.** A Dispatch task that is still on the computer stops running when Dispatch turns off for the account, while a task that already moved to the cloud keeps running. Maya looks through her scheduled tasks and finds that the digest had moved to the cloud, so she leaves it alone. The tidy-up was still on her laptop and has stopped.

**She considers where that work goes now.** With Cowork in the cloud, she can start a task on the web, in Claude Desktop, or in Claude Mobile. Every task is a separate session, and Claude continues even with the computer off. The tidy-up is a different case, because it touches local files, and tasks that use files, apps, or a browser on the computer need Claude Desktop open.

Two limits apply: Cowork isn't a feature-for-feature match for Dispatch, and organizations with the HIPAA configuration applied can't use Cowork in the cloud.